**Q: In the Claude Agent SDK email-agent demo, does my frontend need to ask the server for the list of action templates? I assumed there was a request message for that.**

No request message exists for it. Under the demo's Actions Specification (v2), the server sends the available templates on connection, over the WebSocket:

```typescript
{
  type: "action_templates",
  templates: ActionTemplate[]
}
```

An `ActionTemplate` is the metadata and parameter schema of a user-specific operation, which the agent later fills in with exact parameters. Note that this message has just two fields, `type` and `templates`. It is the only action message in the protocol without a `sessionId`. The single action message that a client sends is `execute_action`, which runs an action and has nothing to do with listing templates.